**A model dropdown for an internal agent builder**

At a furniture retailer, staff will assemble their own agents from a form, and the developer needs to fill the model menu with valid choices only. The agents run on Claude Managed Agents, the beta feature (header `managed-agents-2026-04-01`) that replaces a hand-written agent loop with managed infrastructure. It supports these 20 model IDs:

- `claude-fable-5-2`, `claude-fable-5-1`, `claude-fable-5`
- `claude-mythos-5-2`, `claude-mythos-5-1`, `claude-mythos-5`, `claude-mythos-preview`
- `claude-opus-5-6`, `claude-opus-5-5`, `claude-opus-5`, `claude-opus-4-8`, `claude-opus-4-7`, `claude-opus-4-6`, `claude-opus-4-5-20251101`
- `claude-sonnet-5-6`, `claude-sonnet-5-5`, `claude-sonnet-5`, `claude-sonnet-4-6`
- `claude-haiku-5-5`, `claude-haiku-4-5-20251001`

The chosen ID goes in the `model` field of the agent definition. Only two entries carry a date suffix, `claude-opus-4-5-20251101` and `claude-haiku-4-5-20251001`, so the menu should store every string exactly as listed.